**Queueing a large backlog without launching it all at once**

An orchestrator on the Claude API can plan many subtasks while only some of them execute simultaneously. Anthropic's orchestration-mode example achieves this with separate limits on queue size and parallelism. Prompts from a `Workflow` tool call are accepted up to the first limit and pass through the result journal, which reuses saved results, while the second limit bounds how many subagents are active together. In PHP the port is sequential; in Python the parallelism cap is 10. The queue limit is `MAX_TOTAL_SUBTASKS`, and the parallelism limit is `MAX_CONCURRENT`.